**Five tools to check before choosing Path A or Path B**

Five tools need to be present before a user picks between deploying the Canopy demo app (Path A) and creating a new project (Path B): AWS CLI v2, Docker, AWS CDK, GitHub CLI and Node.js 18+. They are checked with `aws --version`, `docker --version`, `cdk --version`, `gh --version` and `node --version`, and the user is told what to install if any of them is absent. Only then does Claude Code ask which path the user wants. These two steps make up the start of the onboarding flow written in CLAUDE.md in Anthropic's archived repository anthropics/riv2025-long-horizon-coding-agent-demo.